**Q: At what level does EFS get applied on Claude Platform: organization, workspace or model?**

The workspace. Enterprise Frontier Safeguards (EFS, in beta) is enabled for one workspace at a time, and doing so alters nothing in your other workspaces, even those on Legacy ZDR (Zero Data Retention).

Inside an enabled workspace it is all-inclusive. Every request to every model falls under EFS, and that includes models with no data retention requirement. Suppose you have workspaces A and B and enable EFS on A: all models called from A use EFS, while B behaves as it did before.